**Q: I keep mixing up when to ask claude-tag-oncall for a status update, a write-up or a shift report. Could you sort out the timing?**

Each is a separate skill in the claude-tag-oncall plugin. `incident-sitrep`, the situation report, is for the incident channel while the incident is live: "@Claude sitrep", "@Claude where are we?", "@Claude catch me up" or "@Claude write a customer-facing update". `incident-postmortem` also belongs in the incident channel, but once the incident is mitigated: "@Claude write up this incident" or "@Claude write the postmortem". `oncall-handoff`, the shift report, usually runs on a schedule at rotation change, which you ask @Claude to set up. To run it by hand, say "@Claude run the handoff".